# Decision guide: which Claude Code variable turns off what

Each environment variable below switches off one piece of Claude Code behavior. Match your goal to a row, then read what the change leaves in place.

| You want to | Set | Keep in mind |
|---|---|---|
| Remove the WebFetch tool | `CLAUDE_CODE_DISABLE_WEB_FETCH=1` | WebSearch is still available. Needs v2.1.285 or later. |
| Disable workflows | `CLAUDE_CODE_DISABLE_WORKFLOWS=1` | The `disableWorkflows` setting is equivalent. |
| Stop session recaps | `CLAUDE_CODE_ENABLE_AWAY_SUMMARY=0` | It overrides the `/config` toggle and `awaySummaryEnabled`. |
| Render every transcript message in fullscreen | `CLAUDE_CODE_DISABLE_VIRTUAL_SCROLL=1` | It is meant for blank regions while scrolling. |
| Start PowerShell tool commands directly on Windows | `CLAUDE_CODE_DISABLE_WINDOWS_SHELL_LAUNCHER=1` | Needs v2.1.269 or later. |

**The recap variable uses `0` for off.** It differs from the other rows because it works in both directions. `0` forces recaps off no matter how the `/config` toggle is set, while `1` forces them on when `awaySummaryEnabled` is `false`.

**Virtual scrolling has a specific trigger.** Reach for that variable if fullscreen rendering shows empty areas where messages should be.

**Bypassing the Windows launcher gives something up.** By default, PowerShell tool commands start through a `cmd.exe` launcher, so one that runs in the background carries over to the session's next process, as happens when you background the session. Once the variable is set, such a command stops as soon as the session's process exits. Leave the variable unset if you rely on long background PowerShell commands. Bash commands behave the same either way.

A variable exported in a shell lasts for that terminal session. One placed under `env` in a settings file applies each time `claude` runs.